**An old blog post convinced me that serious apps always use several cache breakpoints with Claude. Is one really amateur hour?**

One `cache_control` breakpoint at the end of the static content is sufficient for most Claude API prompts. Prompt caching calls for more in only three cases:

1. A growing conversation pushes the breakpoint 20 or more blocks past the last cache write, which puts the prior entry outside the lookback window.
2. Sections update at different frequencies and should be cached independently. System instructions that rarely change and RAG context (retrieved documents) that changes daily could take two breakpoints.
3. You need explicit control over what gets cached for cost optimization.

An app that matches none of these has no need for a second breakpoint.